**HTTP 421 from the commerce-agents merchant server**

A 421 response seen while tunnelling to the merchant tools of anthropics/commerce-agents comes from a DNS-rebinding check, which answers that way when the tunnel does not rewrite the `Host` header. The development setup that avoids it is an HTTPS tunnel ending on loopback and sending `Host` as `127.0.0.1:<port>`, where the port is the one the server listens on. The check belongs to merchant-mcp-server, the reference MCP server for the hosted merchant agent.